**What order does claude-for-legal's `aia-generation` skill work in, start to finish?**

It lays out seven steps for producing an AI impact assessment. First, Claude reads the team's practice profile and confirms that the impact assessment house style is populated. Second, it picks the fast or full risk track from the governance tier and the use case's characteristics. Third comes intake, which is conversational rather than a form. Fourth, it classifies the system under each regime in the regulatory footprint, researching tier, prohibited-practice exposure and applicable obligations, and citing primary sources. Fifth, it writes the assessment in house style. Sixth, it diffs the assessment against the AI policy commitments in the profile. The seventh step produces the output.